Some workflows belong to a single codebase, while others reflect how one developer likes to work. Claude Code keeps the two apart by giving custom Agent Skills, which are directories with a `SKILL.md` file, two filesystem locations and needing no API upload for either. Guidance meant for a project goes in `.claude/skills/`. Guidance meant for you personally goes in `~/.claude/skills/`.